Views on Nadia's woodworking channel have slid for several weeks, and a single chart won't explain why. Working it out means checking one thing, then another, and connecting the results.

For work like this, the Windsor.ai for YouTube & Video plugin includes video-analyst, a YouTube analyst for Windsor.ai. It is meant for multi-step work on the user's YouTube channels. Diagnosing a drop in views or watch time is one of its stated uses, which matches Nadia's problem. Another is finding which topics, formats and traffic sources drive growth, a question she may turn to once she understands the decline. Traffic sources are the routes by which viewers reach her videos. The plugin is made by Windsor.ai, is listed in the Claude marketplace and is read-only, so video-analyst works from her channel's analytics without altering the channel.